**I'm new to MCP tunnels on Claude Platform. I pasted the token value during setup, our firewall isn't blocking anything outbound, and the tunnel still won't come up. Could the token be to blame even though I set it?**

Yes. Having set a token doesn't rule it out. The `TUNNEL_TOKEN` that cloudflared uses can stop an MCP tunnel (a research preview feature) from connecting in three ways: it can be missing, it can be expired, or it can have been copied incorrectly.

Look at the cloudflared logs first. Then confirm that `TUNNEL_TOKEN` is actually present, that it hasn't expired, and that the value matches the original exactly. Since you pasted it by hand, a copying mistake deserves a careful check.